Making changes consistently across a whole codebase calls for a tool that grasps project structure, dependencies and architectural patterns on its own while carrying out tasks spanning many files. An effective agentic coding tool should also find its way through complex code without extensive manual setup beforehand. Anthropic's Code Modernization Playbook sets out this expectation and calls the capability deep codebase awareness.